**List Service Accounts endpoint (Claude API, beta)**

`GET /v1/organizations/service_accounts` is the List Service Accounts endpoint in the beta organization API of the Claude API. A call to it returns the service accounts in the organization that the caller is part of. The full URL is `https://api.anthropic.com/v1/organizations/service_accounts`. Callers authenticate with an OAuth access token that has the `org:admin` scope, and the endpoint does not accept Admin API keys.

```
GET /v1/organizations/service_accounts
```